An enum offered through MCP (Model Context Protocol) elicitation can allow one choice, allow several choices, or use the older non-standard `enumNames` form. Proposal SEP-1330 (created 2025-08-11) gathered all three under a single TypeScript type. It first merged the untitled and titled multiple-choice forms, `UntitledMultiSelectEnumSchema | TitledMultiSelectEnumSchema`, under the name `MultiSelectEnumSchema`. It then combined that with the single-select and legacy types:

```typescript
export type EnumSchema =
  SingleSelectEnumSchema | MultiSelectEnumSchema | LegacyEnumSchema;
```

The resulting name is `EnumSchema`. Since SEP-1330 is Final and preserved as history, later protocol changes are not reflected in it and the current specification decides.